Validating that the Claude Code Security Reviewer's code functions takes two shell commands. Change into the repository directory first, then point pytest at the `claudecode` directory with the `-v` flag, which together run all tests:

```bash
cd claude-code-security-review
pytest claudecode -v
```

This is the testing procedure given in the README of the GitHub repository anthropics/claude-code-security-review.